**Q: I'm new to Confluent Cloud and need our managed connectors to reach resources in our cloud account. Does the Streaming Skills Plugin for Claude help with that, and how does the access work?**

It has a skill for this job, called `confluent-cloud-provider-integration`. The skill walks a user through setting up a Confluent Cloud provider integration and then validating it. The goal, as the plugin's marketplace listing states it, is for fully-managed connectors and Tableflow to reach resources at a cloud provider (abbreviated CSP). Access happens through a short-lived assumed identity. The same integration therefore serves your connectors and Tableflow, which the plugin also uses for data lake integration in its Change Data Capture skill.